# Triage: your S3 key changed, so how was the setup built?

**Applies to:** Enterprise Frontier Safeguards (beta) customer-owned storage on Amazon S3, managed through the Admin API.

**Symptom:** You activated a bucket, no workspace uses it yet, and the request to attach it to a workspace is refused. Someone changed the bucket's default encryption key after activation. Anthropic repeats its check of the bucket at attach time, which is where the change is caught.

What you can do about the new key depends on the IAM roles that Anthropic assumes in your account. Ask these questions about them.

**Do the roles have fixed names, such as `anthropic-efs-ingest`?** Don't register the same bucket a second time. Create a new bucket, using the setup file that Anthropic provides.

**Did the roles come from Anthropic's CloudFormation template or Terraform file?** Both set the roles up for one key. Neither has a supported way to use a different one.

**Did you create the roles with your own tooling?** A move to another KMS key is possible, in this order:

1. Delete the External Storage, which is the bucket's registration with Anthropic.
2. Give the roles access to the new key, leaving out `media-erasure`.
3. Update the new key's policy for S3 Inventory.
4. Switch the bucket's default encryption to the new key.
5. Register the bucket again and activate it.

The AWS changes in steps 2 to 4 sit between the delete and the new registration.